Five included servers sit together in one row of the connector table for Anthropic's sales plugin: Crunchbase, Lusha, Apollo, ZoomInfo and Clay. A team that uses Clearbit instead will find it in that row as the single other option listed. The row is the data enrichment category, and `~~data enrichment` is its placeholder in the naming shared across the knowledge-work-plugins repository.